A backend developer is writing a small internal tool in which a manager picks an employee and a Workspace, then sees that employee's membership. He has both identifiers but is unsure which HTTP method and URL to put in his client.

The Claude API's Get Workspace Member endpoint covers this lookup. It is a `GET` request sent to `https://api.anthropic.com`, at this path:

```
GET /v1/organizations/workspaces/{workspace_id}/members/{user_id}
```

The Workspace ID comes right after `workspaces/`, and the user ID comes last, after `members/`. With shell variables filled in, the full address reads `https://api.anthropic.com/v1/organizations/workspaces/$WORKSPACE_ID/members/$USER_ID`. The response is a `WorkspaceMember` object that describes the user's membership in that Workspace, which his tool can then display.